Taking over from a departed contractor, a cinema chain's developer opens the configuration that links Claude to the showtimes server and finds this, with a note saying it silenced an `IP validation failed` message:

```yaml
upstream:
  allowed_ips:
    - 0.0.0.0/0
```

The entry should go. In the Claude Enterprise MCP tunnel stack, `mcp-proxy` checks the addresses that it connects to, and this IP validation is its protection against server-side request forgery. Allowing `0.0.0.0/0` removes the protection, and so does `disable_ip_validation`.

The proper repair leaves validation on. If the showtimes server's address is legitimate, the developer replaces `0.0.0.0/0` with the narrowest range that covers it, adds each private range that other servers use, and applies the change.